A ski resort's developer has built a lift-and-lessons agent with Claude Managed Agents and is deciding between Claude Platform on AWS and Claude Models on Google Cloud (Anthropic managed). She wants to know how much of her Terraform module works on each, including a run that fires on a schedule every morning.

The Anthropic Terraform provider offers these Managed Agents resources on both platforms:

* `anthropic_beta_agent` and `anthropic_beta_environment`
* `anthropic_beta_vault` and `anthropic_beta_vault_credential`
* `anthropic_skill` and `anthropic_beta_skill`
* `anthropic_beta_memory_store` and `anthropic_beta_memory`

Types with `beta_` in the name call a beta API. The morning run is where the platforms differ: `anthropic_beta_deployment`, the resource for scheduled deployments, is on the Google Cloud list and missing from the AWS list. Her module should include that resource only in its Google Cloud variant.